**EFS setup flow in four steps**

The setup flow for Enterprise Frontier Safeguards (EFS, beta) on Claude Platform runs in the Verification Portal at portal.anthropic.com:

1. Under **Programs**, open **Enterprise Frontier Safeguards**.
2. Click the setup button on display. **Finish setup** is one possible label.
3. Answer the prompts on how each organization is used and whether it processes PHI.
4. Stop at the terms, then accept them or finish without them, as decided beforehand.

Some choices, such as linking an organization or selecting **Customer use**, can't be undone by the company itself.